**Q: AI-made course materials: what am I still responsible for checking?**

In Claude Academy's AI Fluency for Educators course, this comes under Diligence, one of the 4Ds along with Delegation, Description and Discernment. When you create learning materials with AI, Diligence covers four things:

- protecting sensitive data
- verifying accuracy
- checking for bias
- being transparent about AI's role

Lesson 4's exercise puts several of these into the final checks. For a slide deck, you verify factual accuracy and document how AI contributed. For a quiz, you confirm that all answers are correct and look for unintended bias or confusion. For a study guide, you make sure the answer keys are accurate.